**Judging old-versus-new equivalence a second time**

To check again that modernized code matches the legacy on the cases used in development, Claude regenerates the new side's outputs and compares them. This happens only if `analysis/$system/equivalence/cases.json` is present, and its `new.command` names the script when one was recorded. A system with several modules stores each module's `cases.json` and `fresh-cases.json` under `analysis/$system/equivalence/<module>/`, with one comparison for each. Since the verdict-producing proof pack reads those cases files directly, the output path serves the report alone. The Code Modernization plugin's `modernize-verify` command does this with `compare.py`:

```
python3 "${CLAUDE_PLUGIN_ROOT}/scripts/compare.py" analysis/$system/equivalence/cases.json --out analysis/$system/EQUIVALENCE.json
```